If writing design specs in Claude Cowork is a regular part of your job, you can keep three things attached to the work: your spec template, your instructions and memory. The way to do it starts from the working folder, where your threads, notes and screenshots are collected and where Claude saves the spec. Create a project from that folder.